**Deep-dive follow-ups on a discovery record in Claude**

Claude can deep-dive on a specific area of a discovery record when a follow-up prompt asks it to. One example is violations related to change orders within a project or contract. The lawyer can ask Claude to pull every related email and document and to tell the complete story of each one: what was requested, how the other party responded, and when that party later cited it as causing delays.